# Worked Numbers: Cache Duration for a Human-Approved Migration Agent

A Claude API agent migrates code modules, one conversation per module, and pauses for an engineer to approve each step. All conversations open with the same 20,000-token system prompt.

**Sharing the prefix.** Automatic prompt caching amortizes only inside a single conversation. Because these independent conversations repeat one static prefix, the team marks its end with an explicit `cache_control` breakpoint. In Anthropic's cookbook example, that single move roughly halved cost per task over a queue of independent tasks.

**Pricing one write.** Expressed in base-input token equivalents:

| Duration | Write multiplier | 20,000-token write |
|---|---|---|
| Default | 1.25x | 25,000 |
| 1 hour | 2x | 40,000 |

The extra 15,000 is worth paying only if it avoids misses. Confirm the multipliers against current pricing before computing savings.

**Measuring gaps.** The team records the time from the start of one request to the start of the next, because generation time uses up the cache lifetime too. The mean gap is 40 minutes, which seems to favor the 1-hour duration. The distribution says something different:

- Many rapid tool turns, close enough together that the default already hits.
- A cluster of approvals taking around 15 minutes.
- A few multi-hour waits, which inflate the mean. Beyond an hour the longer duration costs more than the default, because the pricier entry expires unused.

**Choosing.** Only the middle cluster benefits from a longer-lived entry. Those pauses sit well short of an hour, so the team also prices a keep-alive: a request with `max_tokens: 0` sent during the wait. That technique can undercut the 1-hour duration, most of all on models whose cache reads are cheapest. Read rates vary by model, so the team computes both options with its own model's rate.